A spreadsheet macro at a property-management firm looks for repeated IDs and changed rows in its downloaded Anthropic access records. For the Access Transparency transparency log (beta), Anthropic's open-source verifier `axt-verify` makes these comparisons itself and exits with status `1`, a verification failure, in three related cases:

- An event inside the run's window (7 days by default) is served differently from what an earlier run recorded: different leaf bytes (the event's log entry), a different index, or no index where it had one.
- An event is still pending, meaning no published checkpoint covers its index, 24 hours after the run first saw it.
- One activity `id` shows up at two indices, or twice at one index with different content, within a single run or a single `events FILE` input.

Keep the state file and output, and report the failure to Anthropic as a security finding.